**`stats` on a session thread**

`stats` holds timing statistics for a Managed Agents session thread in the Claude API (beta). It is null until the thread's first status transition. Its optional numeric fields are measured in seconds:

- `active_seconds`: cumulative time spent actively running, excluding idle time.
- `duration_seconds`: elapsed time since thread creation, frozen at the final update for archived threads.
- `startup_seconds`: time taken to begin running, which is zero for child threads because they start immediately.